**I have a PHP app and want to call Claude from it. Is there an official package, and what PHP version do I need?**

Yes, the Anthropic PHP SDK gives PHP applications access to the Claude API. It requires PHP 8.1.0 or higher, so check your runtime version before installing. The package name is `anthropic-ai/sdk`, and you install it with Composer. Add the Guzzle HTTP client in the same command, since Guzzle is the client recommended for this SDK:

```bash
composer require "anthropic-ai/sdk" "guzzlehttp/guzzle:^7"
```

That one line brings in both the library and version 7 of Guzzle, which the SDK can set up for streaming responses without extra work from you.